A support lead at an online shop has an agent working on "Order #1234 inquiry". When the work began, her backend saved an identifier starting with `sesn_`, and now she wants her dashboard to show where that one piece of work stands.

That identifier belongs to a Managed Agents session, and the Claude API fetches one such session through the Get Session endpoint, `GET /v1/sessions/{session_id}`. The endpoint is in beta. It suits her dashboard because it looks up exactly one session by ID and returns the session object, with fields such as `status`, `title` and `updated_at`.

```bash
curl https://api.anthropic.com/v1/sessions/sesn_011CZkZAtmR3yMPDzynEDxu7 \
    -H 'anthropic-version: 2026-10-21' \
    -H 'anthropic-beta: managed-agents-2026-04-01' \
    -H "Authorization: Bearer $ANTHROPIC_API_KEY"
```

In the example response for that ID, `status` is `"idle"` and `title` is `"Order #1234 inquiry"`.